**Does risk detection tell me how to fix a problem, or only that there is one?**

*Evaluating self-hosted Claude Managed Agents. A bare "risky" label wouldn't help us much.*

You get more than a label. Results come as findings, each describing one risky act in a session. A finding includes excerpts from the transcript and a type of risk, for example **Followed a prompt injection**.

Most findings, though not all, add a recommended fix and link to the page where you make it. Examples by location:

- **Agent:** turn off tools that it doesn't need, or change a tool's permission.
- **Vault:** move a secret into a vault, or replace the secret.
- **Memory store:** edit a memory or remove it.